A new sales hire DMs Claude in Slack before connecting a Claude account, and the IT administrator, Wen, needs to know what that conversation can reach.

In Claude Tag, a one-to-one DM session for a member without a Claude account runs as Claude's own identity, the way a channel session does. Two facts decide its access:

* **Bundles.** A bundle is an admin-managed set that can include credentials, domain entries, repository grants and plugins. The session reaches the same bundles as a channel that the member creates in that workspace.
* **Personal connectors.** The member has no Claude account, so the session has none.

Wen can answer her question by checking which bundles a channel created by this hire in that workspace would reach. A DM from a member who has connected a Claude account works differently and runs on that member's own account.